# Claude Duet settings: questions from a first week

Claude Duet is a research preview that you reach through a waitlist on Pro, Max, and Ultra plans in the US, India, Indonesia, Brazil, and Japan. It shares its account settings and usage limits with Claude.

**Do I have to explain my earlier work again?**
Often not. Claude Duet can search previous conversations for context. Two sets are searchable: chats with Claude Duet, and chats in Claude that sit outside of projects.

**What happens to a chat I delete?**
It drops out of search.

**How do I stop the searching?**
Open **Settings > Your Claude** and turn off **Search and reference chats**. In the older Settings layout, the path is **Settings > Memory**. Claude uses this same setting for its own chat search.

**Will my bill go up?**
No. During the research preview, the three eligible plans include Claude Duet at no extra cost.

**Then why did I hit my limit earlier than usual?**
Claude Duet spends your plan's weekly limits, and any five-hour session limit, at the rate that chats in Claude do. What it does in the background, such as the morning brief and check-ins, is counted as well.

**Can I refill my limits?**
Yes, with a limit reset. During the preview, Pro gets three, and Max and Ultra get one. Each is a full reset that restores the five-hour session limit and the weekly limits together.

**Does a reset apply by itself?**
It takes effect when you choose to use it in **Settings > Usage**, on the web or in Claude Desktop. Use it before it lapses, as unused resets expire on December 15, 2026.